A crowdfunding platform is choosing between two Git servers for code that an agent will maintain. The developer wants one question to put to both vendors about access tokens before signing anything.

For self-hosted Claude Managed Agents, the question is whether the host accepts a token as the password of HTTP Basic authentication when the username is `x-access-token`. That is the requirement a Git host has to meet for token authentication:

- Scheme: HTTP Basic authentication
- Username: `x-access-token`
- Password: the token

A host that turns away this combination, for example because it demands a personal account name beside the token, doesn't meet the requirement. Falling back to SSH keys is no way around it, because the server doesn't support SSH. Whichever host passes must also appear in `git.allowed_hostnames`, or the server won't accept its repositories.